**Q: I just got one of those little Cardputer gadgets for Code with Claude Makers. Is there some Claude plugin that sets it up for me, or do I have to do everything by hand?**

There is a plugin for it. CWC Makers, listed in the Claude marketplace, handles onboarding for the Code-with-Claude Makers Cardputer, which is an M5Stack Cardputer-Adv device. The whole setup runs from a single command:

```
/maker-setup
```

Plug in the M5Stack Cardputer-Adv and run that command from CWC Makers. It covers the onboarding in one pass: it fetches the build-with-claude repo, puts UIFlow firmware on the device, and adds the Claude Buddy app bundle.